**Order of operations: retention setting or key attachment first?**

*Our organization is on Legacy ZDR and I'm scripting out the steps for putting our own encryption key on a Claude workspace. Can I attach the key now and sort out data retention afterward?*

No, retention comes first. A customer-managed encryption key (CMEK) needs a workspace that retains data. In an organization that uses legacy zero data retention (Legacy ZDR), the attach is refused as long as the workspace doesn't retain data. Put the steps in this order: switch the workspace to **Standard data retention**, then attach the key. If you reverse them, the attach step gets refused, and you'll have to change the retention setting before trying it again.